**Hi! I'm sketching a Terraform module for our support agent: the agent, its environment, a schedule, secrets, memory. What resource names am I looking for?**

The Anthropic Terraform provider covers the long-lived parts of Claude Managed Agents, which you create once and which last across sessions:

- The agent: `anthropic_beta_agent`
- Its environment: `anthropic_beta_environment`
- A scheduled deployment: `anthropic_beta_deployment`
- Authentication with vaults: `anthropic_beta_vault` and `anthropic_beta_vault_credential`
- Agent memory: `anthropic_beta_memory_store` for the store and `anthropic_beta_memory` for a document
- Skills: `anthropic_skill`

All of them are set up in the workspace that the provider acts in. On the Claude API, your credential normally determines that workspace. Types with `beta_` in the name call beta APIs, and the list of usable types differs on the cloud platforms.